The Slack × Claude Managed Agents bridge is a quickstart in the `managed-agents/slack` directory of the anthropics/claude-quickstarts GitHub repository. It works as a stateless webhook bridge. When Slack sends an `app_mention` event, the bridge creates a Managed Agents session and attaches routing metadata to it. Once Claude has run to idle, the `session.status_idled` webhook fires, and the bridge answers in the original Slack thread by calling `chat.postMessage`.